`CLAUDE_CODE_DISABLE_SHIP` is a variable that turns off Claude Code's `/ship` and `/steward`, the commands that open and watch pull requests. It requires Claude Code v2.1.331 or later and can be set in your shell or under `env` in a settings file. To get the commands back, unset it, then quit and start `claude` again:

```bash
unset CLAUDE_CODE_DISABLE_SHIP
```

It can produce `Nothing started. Claude Code's built-in /ship is turned off while`, or `/ship is turned off right now` if it was set after the session started.